# How to prepare and deploy the Claude Enterprise MCP tunnel stack

The tunnel stack is a few containers, from Anthropic's published images, that run in your network and let Claude in claude.ai reach a private Model Context Protocol (MCP) server. These steps assume a Claude Enterprise organization that already has access to MCP tunnels.

1. **Pick a deployment method.** Use Helm if the stack will run on Kubernetes. Use Docker Compose if it will run on a Linux host.
2. **Allow outbound traffic.** The stack has to open connections from your network out to Anthropic. The `tunnel-client` component connects out with a connect token and stays connected.
3. **Account for a forward proxy.** If outgoing traffic in your network passes through an HTTP forward proxy, the stack can reach Anthropic that way. A forward proxy is a piece of your network and is distinct from `mcp-proxy`, the stack component that matches each request's hostname to a route.
4. **Create the tunnel.** An Owner (a member with the Owner or Primary Owner role) creates the tunnel and its tokens under **Organization settings > Tunnels**, and the infrastructure team runs the stack with those tokens.
5. **Add the connector.** The Owner adds it under **Organization settings > Connectors**. With the tunnel domain `abc123.tunnel.anthropic.com`, the route name `docs` and the server path `/mcp`, the URL is `https://docs.abc123.tunnel.anthropic.com/mcp`.
6. **Test with a tool call from Claude.** Claude is the only party that can send requests to the tunnel domain, so a browser or `curl` cannot verify the deployment.